A contractor named Tomasz already has a Windows bot that pulls participants' camera frames out of Zoom meetings. His client now wants whatever the presenter puts on screen as well, and Tomasz wonders whether that means learning a second set of interfaces.

The rendering pattern stays the same. The partner-built Zoom plugin in Anthropic's knowledge-work-plugins repository explains that, in the Zoom Meeting SDK for Windows, raw screen share capture uses the same `IZoomSDKRenderer` and `IZoomSDKRendererDelegate` pattern as raw video capture. The renderer is the object that subscribes to a user, and the delegate is the class that Tomasz implements to receive the frames.

The difference lies in the data type named in the subscription. Video capture subscribes to `RAW_DATA_TYPE_VIDEO`, while screen share capture subscribes to `RAW_DATA_TYPE_SHARE`. Tomasz therefore calls `subscribe(userId, RAW_DATA_TYPE_SHARE)` on a renderer, passing the ID of the participant who is sharing.